**One assistant message, however many requests it took**

A report that needed four Claude API requests still appears in the conversation history as a single `assistant` message. The blocks from the fourth response are appended to that message, exactly as the earlier ones were. When the user then asks a follow-up question, the request carries the new `user` message and leaves the resumption token out, because the turn has ended. This is the path for a stop such as `end_turn` in Resumable Messages (beta header `resumption-2026-10-08`). It does not apply to the uncommon `schema_enforcement_failed` case, where the response is dropped and its tool calls are left unexecuted.